Diego does most of his work with Claude Code in the terminal. He once pulled several conversations into the desktop app to read them comfortably, assuming the app held duplicates. Later, one conversation was missing from the terminal as well.

In Claude Desktop on third-party (3P), a terminal session that you resume in **Code**, or import with **Help > Troubleshooting > Import Claude Code CLI Sessions…**, uses the terminal's own transcript in `~/.claude/projects/`. No copy is made. When the app deletes the session, as automatic deletion does after `codeSessionRetentionDays` days without activity, it deletes that transcript too.

The transcript survives in some cases, such as when Claude Code is running the conversation or wrote to the transcript in the last `codeSessionRetentionDays` days. Diego hadn't touched his in months, so neither example applied, and a deleted session can't be recovered.